The from-source install of `ant`, the Claude API's command-line tool, uses `go install` and requires Go 1.26.11 or later. The resulting binary is written to `$(go env GOPATH)/bin`. The second command below appends that directory to `PATH` and is needed only when the directory is not already listed there.

```bash
go install github.com/anthropics/anthropic-cli/v2/cmd/ant@latest
export PATH="$PATH:$(go env GOPATH)/bin"
```